**Architecture brief: code execution in a Java inventory service**

*Proposal.* Let Claude analyze stock levels with the code execution tool, which runs Bash commands and file operations in a sandboxed container, and return a restocking report as a file.

*Where it runs.* The tool is offered through the Messages API, for all models, on four platforms: the Claude API, Claude Platform on AWS, Claude Models on Google Cloud (Anthropic managed) and Microsoft Foundry (hosted on Anthropic). The service calls the Claude API today.

*Reaching our own functions.* The analysis needs a stock-lookup tool that the service defines. Programmatic tool calling lets code inside the code execution container call such developer-provided tools. It was added in `code_execution_20260120`, so the tool definition uses that version or `code_execution_20260521`:

```json
{"type": "code_execution_20260120", "name": "code_execution"}
```

Model choice matters here. Claude Haiku 4.5 accepts this type but lacks programmatic tool calling, and the newer versions act like `code_execution_20250825` on it. The service will use `claude-opus-5-6`.

*Collecting the report.* The Java SDK downloads a file created by code execution with `client.files().download()`, the same form that the Rust SDK uses. Sibling services would write it differently: `client.Files.Download()` in C# or Go, and `$client->files->download()` in PHP.

*Data handling to record.* Calls to `/v1/messages` that include the `code_execution` tool are not eligible for zero data retention, and they are not eligible for HIPAA. The tool's container data is retained for up to 30 days.